**Resuming a conversation under the wrong login**

Amara switches between a personal Claude account and her employer's organization on one laptop. More than once she has picked up an earlier Claude Code conversation without noticing that she was signed in to the other account.

Claude Code 2.1.339 (December 7, 2026) added a terminal prompt before a conversation continues on a different account or organization than it started on. It offers three options: exit, change login, or continue in a copy. Amara can change login to return to the original account.

For people who switch on purpose, the release also added a "don't ask again" choice to the "This session belongs to another account" dialog, and an environment variable that turns the dialog off:

```bash
CLAUDE_CODE_DISABLE_ACCOUNT_DIALOG=1 claude
```